Switching a Helm-installed Claude Enterprise MCP tunnel to the correct tunnel's connect token means creating a second Secret and pointing the values at it. Note which Secret is in use now. Then enter the Owner-provided token at this prompt, replacing `mcp-tunnel` if the install has a different name:

```bash
(
  printf 'Connect token: '; read -rs TOKEN; echo
  [ -n "$TOKEN" ] && printf %s "$TOKEN" |
    kubectl -n mcp-tunnel create secret generic "tunnel-connect-$(date +%Y%m%d%H%M)" \
      --from-file=connect-token=/dev/stdin
)
```

The output gives the new Secret's name. Both the old name to record and the new name to set live in one Helm value, `tunnel.connectTokenSecret`.